SonarQube is Sonar's platform, and it provides AI code verification that helps developers automatically detect and fix quality, reliability and security issues. Sonar has an entry in the "Powered by Claude" directory, Anthropic's curated list of businesses that use Claude, under Cybersecurity and Coding tools. According to that entry, Claude powers Sonar's AI features across CI (continuous integration), IDEs and AI agents.